One evening a piano teacher tries to join a lesson-booking service while adding its connector in Claude. The service's attempt to learn who she is fails, and nothing indicates a denial. The developer's handler tells her to start over from scratch.

Sign-up from a connector, in the signing in with Claude beta, calls for a second chance first. The step that failed is the service's sign-in request to `auth.claude.com`. When it fails for any reason other than `access_denied`, the authorization server holds on to Claude's saved request, which asks for access to her account with the service, and offers to try again.

Should the retry fail too, the server redirects to the `redirect_uri` from Claude's request, passing Claude's `state` and `error=server_error`. An `access_denied` result is handled differently, with the login page and a way to cancel.